**All our MCP servers live in `10.0.0.0/8`. Can I make the tunnel proxy refuse the other private networks?**

You can, by listing only that range. `upstream.allowed_ips` tells `mcp-proxy`, the proxy in the Claude Enterprise MCP tunnel stack, which IPv4 addresses or ranges it can connect to. Without the field, three ranges apply: `10.0.0.0/8`, `172.16.0.0/12` and `192.168.0.0/16`.

Whatever you write takes the place of that whole default list, with nothing carried over:

```yaml
upstream:
  allowed_ips:
    - 10.0.0.0/8
```

Under this configuration, `172.16.0.0/12` and `192.168.0.0/16` are no longer allowed. If you later route to a server in one of those networks, add a range that covers it.